Consider a stored OAuth credential that has no refresh token and gets a 401 from its MCP server. Validating it in Claude Managed Agents (beta) with `mcp_oauth_validate` shows both halves of the problem. The refresh outcome is a `status` and an `http_response`, held in the `refresh` field. The failed handshake step, here the method `initialize`, sits in `mcp_probe` beside an `http_response` listing `status_code`, `content_type`, `body` and `body_truncated`. The object containing both has the type `vault_credential_validation`; selected fields follow.

```json
{
  "type": "vault_credential_validation",
  "has_refresh_token": false,
  "status": "invalid",
  "refresh": {
    "status": "no_refresh_token",
    "http_response": null
  }
}
```